`accumulate($event)`, `isComplete()` and `message()` are the three instance methods that drive `MessageAccumulator`, the Anthropic PHP SDK helper that assembles a streamed Claude API response. They are used in that order: the first once per event inside the loop, the second after the loop to detect a stream that ended early, and the third to obtain the assembled message.

```php
$accumulator = MessageAccumulator::forMessages();
foreach ($stream as $event) {
    $accumulator->accumulate($event);
}
if (!$accumulator->isComplete()) {
    throw new RuntimeException('The stream ended early');
}
$message = $accumulator->message();
```